**Turning off mail deletion in Claude for Outlook**

Mail deletion (`mail.delete`) is on by default in Claude for Outlook, and an administrator can disable it. The add-in then refuses two kinds of action in every permission mode, and users cannot approve them:

* Moving an email, draft, or folder to Deleted Items or Junk Email, or to a folder inside either.
* Deleting emails or drafts through the Microsoft 365 connector from inside the add-in.

The setting does not reach the Microsoft 365 connector used elsewhere, the delete tools of other connectors, or retention policies.